On her Mac, Elena's guard script stops Claude Code from writing into `src`. Her teammate on Windows runs the same script under Git Bash, and Claude's edits go straight through. His `$PWD` prints `/c/project`, so forward slashes seem like they should work.

The cause is the path format that a `PreToolUse` hook receives. This hook runs before Claude Code processes a tool call, and on Windows `tool_input.file_path` arrives with backslash separators, even under Git Bash. A `Write` call delivers:

```json
{
  "hook_event_name": "PreToolUse",
  "tool_name": "Write",
  "tool_input": {
    "file_path": "C:\\project\\src\\index.ts",
    "content": "..."
  },
  ...
}
```

A check for `/src/` never matches that path, and the tool call proceeds as if the hook had nothing to block. Converting separators first, with `FILE_PATH="${FILE_PATH//\\//}"` in a Bash script file, makes the comparison work.